Running a subprocess, signing a request and refreshing credentials can each be a blocking call. If one of them blocks directly inside an `async def` in the Anthropic SDK for Python, a reviewer raises it as Important. The repository's own rules in REVIEW.md of anthropics/anthropic-sdk-python accept such a call when it is placed inside either of these, the first of which comes from `_utils`:

```
asyncify
anyio.to_thread.run_sync
```